# Comparison: Embedding the Zoom SDK, Using a WebView, or Deep Linking

The cost of a native Zoom SDK is large. The SDK Size Optimization guide in the Zoom plugin for Claude, from Anthropic's knowledge-work-plugins repository, lists the Video SDK at about 75 MB on iOS and Android. It also cites Zoom Developer Forum figures in which an Android APK (app package) grows from about 11 MB without the Zoom SDK to about 97 MB with the `arm64-v8a` and `armeabi-v7a` CPU architectures, about 71 MB with `arm64-v8a` alone, or about 47 MB with `armeabi-v7a` alone. Setting `abiFilters 'arm64-v8a'` is expected to save about 26 MB. Where the remaining size is prohibitive, the guide describes two alternatives.

| | Web SDK in a WebView | Deep link to the Zoom app |
|---|---|---|
| Size | No native SDK size impact | Zero SDK size impact |
| Needs | WebView setup and web hosting | Zoom app installed |
| Drawback | Reduced native feature access | Less integrated user experience |

The WebView route loads a hosted meeting page that runs the Zoom Web SDK. Android calls `loadUrl`, while iOS uses a `WKWebView` and its `load(URLRequest(url:))` method.

```kotlin
webView.loadUrl("https://your-app.com/zoom-meeting")
```

The deep link route hands the meeting to the native Zoom app with a `zoomus://` URL. Android passes an `Intent.ACTION_VIEW` intent to `startActivity`, and iOS opens the URL like this:

```swift
if let url = URL(string: "zoomus://zoom.us/join?confno=\(meetingNumber)") {
    UIApplication.shared.open(url)
}
```